Each person signing a contract should be authorized to bind their organization, and once the document is executed, copies should be filed right away in cloud storage or a contract lifecycle management system (CLM). Anthropic's legal plugin gives both recommendations, one about signers and one about records. They are the second and third tips of the /signature-request skill in the anthropics/knowledge-work-plugins repository.